**The system prompt steers; your code confirms**

A system prompt instruction in the Claude Messages API tells Claude how to reply, but it doesn't guarantee how the response starts. A prefill (a developer-written final `assistant` message, accepted only by Claude 4.5 and earlier models) does fix the start. Without one, validate the reply. For a three-option question, this Python code takes the `message` returned by `messages.create`, finds the `text` block by type, trims it, and checks the letter.

```python
answer = next(
    (block.text.strip() for block in message.content if block.type == "text"), None
)
if answer not in ("A", "B", "C"):
    raise ValueError(f"Unexpected answer: {answer}")
```